**Why does our OpenTelemetry feed from Cowork show a file path and a success flag but not what the tool returned?**

That is what OpenTelemetry logging for Cowork and Claude Code records. Tool results arrive as metadata such as size and success, tool inputs as truncated summaries, and files as paths. User prompts and assistant responses are included subject to the content-capture settings an admin configures. Claude Code can also capture tool result content and file contents through optional, size-capped settings. For fuller content, use session transcripts from the Compliance API, available to Claude Enterprise organizations, which include prompts, responses, tool inputs, and tool result text. Anthropic recommends the Compliance API for retrieving session content.